OAuth setup, webhook verification, SDK environment limits, marketplace review, and MCP client constraints are the areas singled out as hard risks when planning a Zoom integration, and they are meant to be flagged early. The list is joined with "or" where it appears in the workflow of plan-zoom-integration, a skill from the partner-built Zoom plugin in Anthropic's knowledge-work-plugins GitHub repository.